Phase 4 of the Canopy build plan is titled Integration + Polish and is the last phase of work on the Canopy project management app. Its steps are user preferences and theme switching, export/import functionality, keyboard shortcuts throughout, animations and polish, dark theme completion, performance optimization, E2E (end-to-end) tests against the running frontend and API, and final testing and bug fixes. The plan is `prompts/canopy/BUILD_PLAN.md` in Anthropic's archived repository anthropics/riv2025-long-horizon-coding-agent-demo.